# How to push Claude Desktop versions yourself and get them applied

Some organizations deploy Claude Desktop builds through their own tooling. Three managed-configuration keys support that workflow.

1. **Block the built-in updater.** Set `disableAutoUpdates` to `true`. This boolean ("Block auto-updates", default `false`, since version 1.2581.0) halts update fetching entirely and never expires, so new versions reach devices only when you deliver them.

2. **Install the newer version.** If Claude is open at the time, a restart notice appears in the sidebar. On Windows, the notice appears for MSIX package installs only, not for the Microsoft Store version or the .exe installer, and switching to the newer version may end tasks of other users signed in on that device.

3. **Let Claude restart on its own.** Turn on `installedUpdateEnforcementEnabled` ("Restart to apply installed updates", boolean, since 3.6556.1) so that Claude restarts itself when nobody acts on the notice. Claude may stay closed afterward. Third-party deployments have it off when unset; in other deployments an unset key follows Anthropic's rollout, and `false` keeps it off.

4. **Choose the wait.** `installedUpdateEnforcementHours` ("Installed-update enforcement window", integer 1–72, since 3.6556.1) sets the hours before that restart. It applies only while `disableAutoUpdates` and the restart are both on. Unset, Claude waits 72 hours and then until the device is idle, meaning 10 minutes without input. A number removes the idle wait.

```json
{
  "disableAutoUpdates": true,
  "installedUpdateEnforcementEnabled": true,
  "installedUpdateEnforcementHours": 24
}
```